S3 event notifications tell a platform on Amazon Bedrock that a new Safety Case has arrived. A Safety Case is what Enterprise Frontier Safeguards (EFS) produces when automated review finds possible misuse in an end customer's Claude traffic. On Bedrock it lands as a file under `review-cases/` in the storage bucket. The platform uses these notifications in place of the alerts described for Claude Platform. Once a Case arrives, the bucket holder has 7 calendar days to save a response.